**Q: No portal clicking, please. What do I paste into a terminal to set up the Entra audience for the Claude API?**

Three Azure CLI commands do it. They create the app registration, set its identifier URI and v2.0 access tokens, and add the service principal that lets the audience resolve in your tenant:

```bash
APP_ID=$(az ad app create --display-name claude-api-federation --query appId -o tsv)

az ad app update --id "$APP_ID" \
  --identifier-uris "api://$APP_ID" \
  --set api.requestedAccessTokenVersion=2

az ad sp create --id "$APP_ID"
```

Leave the URI in the `api://<APP_ID>` form, which Microsoft Entra ID accepts everywhere. Entra allows `https://` identifier URIs only for your own tenant's verified domains, so most tenants cannot register `https://api.anthropic.com`. This audience is what your workloads request tokens for during Workload Identity Federation.